For an `exhausted` error about an image, a document, a URL, or a file that the Messages API can't accept, the outcome depends on the thread. This holds in Claude Managed Agents (beta) sessions with async tools, where an `exhausted` error is a `session.error` event whose `retry_status` type is `exhausted`. On a subagent's thread, the error isn't a stop: the server ends the scripts and closes their calls. On the primary thread, the same error is a stop.